**Q: Using the Messages tool runner in the Anthropic SDK. What will the loop look like in an OpenTelemetry trace?**

The SDK wraps the loop in one `anthropic.messages.tool_runner` span of kind `INTERNAL`. Whichever span is current in your application at the moment the loop starts becomes its parent, and with no current span it has no parent.

Two kinds of children hang under it: an `anthropic.messages.create` span for every request that the loop sends, and a tool span for every tool use that the runner runs. A tool span's name is a fixed name, a space, and the tool name, for example `anthropic.tool_use bash`.